The backend of a freight-quoting tool is written in Go and calls the Claude API to read shipment descriptions. Its author tells failures apart by searching the error's text for phrases such as "not found". A teammate who works in Java suggests a chain of catch clauses, ordered from the most specific class to the most general.

That chain is the pattern for the Python, TypeScript, Ruby, Java, C# and PHP SDKs, but not for Go. In the Go SDK, every non-2xx response comes back as `*anthropic.Error`, so the handling takes two steps. First, `errors.As` unwraps the returned `err` into a variable of that type. Second, the code branches on `StatusCode`:

```go
var apierr *anthropic.Error
if errors.As(err, &apierr) {
    switch apierr.StatusCode {
    case 429:
        // back off and retry
    default:
        // other API error
    }
}
```

The string searches can be deleted once the switch is in place.